**Scheduled tasks outlive a deleted classic project**

*So here's a funny one. I deleted a classic project in our Claude Enterprise organization with the Compliance API, the call succeeded, and a teammate says the Cowork scheduled task she set up in it still exists. Did I forget a parameter?*

Nothing was missing from your request. Delete project does not delete the Cowork scheduled tasks in a classic project, which is the kind of project that bundles chats and has `is_coordinated` set to `false`. There is also no other Compliance API endpoint that deletes these tasks, so a script cannot finish the job. The user who owns a task can delete it in claude.ai. Ask your teammate to remove hers there.